**Deciding what to cut from a long CLAUDE.md in Claude Code**

A directory layout, a list of dependencies, or an architecture overview is something Claude can work out by looking at the code, so these are candidates for removal from a checked-in CLAUDE.md. Pitfalls, the reasoning behind decisions, and conventions that depart from a tool's defaults are the parts to retain. Claude Code can suggest trims along exactly this line through its checkup command:

```text
/doctor
```